The `run` function of a tool in the Anthropic TypeScript SDK, such as one made with the beta helper `betaZodTool`, can return image blocks. That return value is also how a tool shows the model a picture of a failure: return the image and don't throw an error. A base64 PNG is returned as follows, where `result.screenshot` holds the image data:

```typescript
return [
  {
    type: "image",
    source: { type: "base64", data: result.screenshot, media_type: "image/png" }
  }
];
```